Collections group the artifacts on a Claude profile. To put an artifact in one, open its three-dot menu on your profile, select "Add to collection," and pick an existing collection or "New collection." A profile can have up to 20 collections, with up to 100 artifacts across them. An empty collection shows only to you. Adding or changing collections requires a paid plan, and Claude profiles are in beta on Ultra plans.